**Q: Is there an npx-style helper I have to install before my Agent Skill can run a Go tool like goimports?**

There is nothing extra to install beyond Go. `go run` is built into the `go` command, and it compiles and runs Go packages directly. That makes it the tool for one-off Go commands written in an Agent Skill's `SKILL.md`, with no `scripts/` directory involved:

```bash
go run golang.org/x/tools/cmd/goimports@v0.28.0 .
go run github.com/golangci/golangci-lint/cmd/golangci-lint@v1.62.0 run
```

Make the command explicit by ending the package path with a pinned version, like `@v0.28.0`, or with `@latest`. A pinned version is what keeps the command behaving the same over time. Go itself is still a prerequisite, so say so in `SKILL.md`.